The `docket-watcher` agent, a Claude Managed Agent template in Anthropic's anthropics/claude-for-legal repository, loads its litigation portfolio from the deploying team's litigation-legal configuration. It reads `matters/_log.yaml` along with the `docket_id` and `court` recorded for each matter. If the team's docketing system is the source of truth, the README says to front that system with an MCP or set up a scheduled sync into the config path.